Two details are easy to miss when auditing token usage on a Claude API request with thinking, the reasoning Claude does before it answers. First, the API adds a system prompt of its own to support thinking for as long as thinking is active. Second, progress updates are included at full length in the billed `output_tokens` total, yet they are left out of the reasoning figure, `thinking_tokens`.